When the files of a new Cowork plugin are written, the directories come first and the `README.md` that documents the plugin comes last. Between them, Claude writes the `plugin.json` manifest and then each component in turn. Exact component formats are kept in `references/component-schemas.md`. That sequence is the order of operations for Implementation, Phase 4 of the create-cowork-plugin skill in Anthropic's knowledge-work-plugins repository.